**I'm seeing `invalid_client` in Claude Desktop with Claude Models on Google Cloud (Anthropic managed). Isn't that only an OAuth client ID problem? We authenticate with a credentials file.**

No, `invalid_client` can also come up with a credentials file, and the check differs by authentication method in Claude Desktop on 3P. In your setup, where a Google credentials file is distributed to devices, verify that the file contains valid Google credentials. The OAuth client ID is the thing to examine for in-app Google sign-in, the method in which users click **Sign in with Google Cloud** and complete the sign-in in a browser. In that case, make sure that the configured client ID is correct.